**Refusal tests for workload authorization grants**

The refusal tests for workload authorization grants (beta, self-hosted Claude Managed Agents) are two sessions whose IDs you look up in your servers' logs. One uses an agent that the authorization server doesn't know, with the same MCP server entry and vault. It must log a `cause` of `grant_refused` and an `answer` of `invalid_grant`. The other uses the allowed agent and a test vault whose credential adds only an existing scope the agent can't have, and must log `grant_refused` with `invalid_scope`. Without that log result, the scope test passes only when the authorization server's administrator confirms the token was issued without that scope.